**`default_connection_id` in Zapier builds**

`default_connection_id` is the parameter of `manage_zapier_connections` that sets an app's default connection. According to the build-connector skill in Anthropic's small-business plugin, Zapier requires a default before any of an app's actions can run, even with only one connection. The skill describes this as by design, so the owner chooses consciously instead of Zapier picking silently among multiple accounts. Claude finds the `connection_id` with `list_zapier_connections` and passes it as `default_connection_id`. Skipping this produces an error like:

```
No default connection is set for Outreach, which is required before running
its actions.
```